An identity administrator has not yet handed over the sign-in client secret, and the engineer deploying Claude apps gateway on AWS wonders whether she can leave it blank for now.

She cannot. In the Terraform module at `examples/gateway/aws/terraform` of anthropics/claude-code, `oidc_client_secret` is required. Terraform creates a Secrets Manager secret and its version from that value, and the ECS tasks inject `latest` of the secret at start. With no version, the tasks fail with `ResourceInitializationError`.

Her `terraform.tfvars` also has to set `region`, `vpc_id`, `private_subnet_ids` and `corporate_cidr`. `acm_certificate_arn` is the certificate for the internal gateway hostname, meaning the host of `public_url` in `gateway.yaml`, and the HTTPS listener of the ALB (the load balancer) serves it. `image_tag` is set after the image has been built and pushed.